**Choosing an endpoint for a single Plugin version**

The Claude platform's beta organization Plugins API offers four endpoints for Plugin versions, all under `/v1/organizations/plugins/{plugin_id}/versions`. Create Plugin Version and List Plugin Versions are two of them. The other two, Get Plugin Version and Download Plugin Version Archive, each address one version through a `{version}` segment in the path, and this guide covers the choice between them.

| Goal | Endpoint | Request |
|---|---|---|
| Retrieve one version | Get Plugin Version | `GET /v1/organizations/plugins/{plugin_id}/versions/{version}` |
| Obtain that version's `.zip` archive | Download Plugin Version Archive | `GET /v1/organizations/plugins/{plugin_id}/versions/{version}/content` |

**Do you have the ID of a particular version and want to retrieve it?** Use Get Plugin Version, which fetches a version of the Plugin by its ID.

**Do you want the most recent version instead?** Get Plugin Version serves this case too, since it can retrieve the Plugin's newest version.

**Do you want the archive itself?** Add `/content` to the end of the path. That request is Download Plugin Version Archive, and it delivers one version's `.zip` file exactly as stored.

**Does the Plugin come from a member's personal plugin marketplace?** Downloads of such Plugins can be recorded on the Compliance API activity feed.

Both endpoints use the `GET` method, and their paths differ only in the final `/content` segment.